**Q: I'm new to Claude Code and noticed it keeps notes that I never asked for. Where do I manage those, and does each git worktree start from scratch?**

Those notes are auto-memory. In Claude Code 2.1.59 (February 26, 2026), Claude began automatically saving useful context there, and the command for managing it is:

```
/memory
```

As for worktrees, they do not each start from scratch. Two days later, version 2.1.63 (February 28, 2026) made project configs and auto memory shared across git worktrees of the same repository. From that release, context saved while working in one worktree was shared with the other worktrees of that repository, along with the project configuration. The sharing applies among worktrees that belong to the same repository.